**Q: Our Allowed egress hosts list has just "Package managers" in it, yet Bash commands in Claude Code can still reach any site. What did I miss?**

That entry doesn't apply in the terminal. In the Enterprise Admin Console's **Allowed egress hosts** list (**Organization settings > Desktop 3P**, **Capabilities** page), **Package managers**, **Public web pages (web fetch)**, and other entries that are objects have no effect on Claude Code in the terminal. When the list holds nothing else, it doesn't turn the sandbox on, so Bash commands can reach every host.

Watch for wildcards too: a list that has a `*` entry has no effect in the terminal. To limit Bash commands on macOS, Linux, and WSL2, list the hosts themselves and leave out the `*` entry.